**When a Plugin's skill clashes with an organization skill**

Omitting `marketplace_id` from a Create Plugin request (`POST /v1/organizations/plugins`) places the Plugin in the organization's library marketplace. There, the upload is refused if a skill inside the Plugin shares its name with an organization skill, one that the Plugins API does not list. Two fixes exist: deleting the organization skill in claude.ai, or giving the Plugin's skill another name. The refusal is HTTP 409, the clashing name is in `details.skill_name`, and the error code is `skill_name_taken`. Access requires a Claude Enterprise organization without HIPAA readiness enabled; Claude Platform (Claude Console) organizations are not supported.